Reviewing a pull request for an event platform's equipment-check page, a senior engineer notices that the code runs its camera and microphone tests and then simply ends. She asks what should happen afterwards.

The Zoom plugin in Anthropic's knowledge-work-plugins repository covers this in the Diagnostic Page Pattern example of its probe-sdk skill. The notes say: "Always release media streams when diagnostics are complete." The example exports a helper for the job, which uses the same `prober` object, an instance of the Zoom Probe SDK's `Prober` class, that ran the checks:

```javascript
export function cleanupStream(stream) {
  prober.releaseMediaStream(stream);
  prober.cleanup();
}
```

It makes two calls in a fixed order: `releaseMediaStream(stream)` on the stream passed in, then `cleanup()`. The example's `runDeviceChecks` function does not call `cleanupStream` itself, so the page has to call it once diagnostics finish.